**I announce a new tab with `tab_opened` right away and add it to `tabs` on the next result, once it has loaded. Fine?**

That ordering breaks a rule of the Claude API's browser use tool (`browser_toolset_20260801`). A tab that a call opened, and that's still open when the call completes, appears twice in the same `browser_state` block: in `state_changes` and in `tabs`, under one `tab_id`.

```json
{
  "type": "browser_state",
  "tabs": [
    { "tab_id": "tab-1", "title": "Documentation", "url": "https://example.com/docs", "active": true },
    { "tab_id": "tab-2", "title": "Pricing", "url": "https://example.com/pricing" }
  ],
  "state_changes": [{ "type": "tab_opened", "tab_id": "tab-2" }]
}
```

On later calls with no side effects, drop the `state_changes` key entirely. The API rejects an empty array there.